Slow tasks and high spend are separate problems for a Claude API application, and the claude-api skill has a workflow for each. When users wait too long, the measure that counts is time per completed task, which for an agent covers every call in the loop plus everything between the calls. The workflow that shortens this wait is invoked as `/claude-api latency-optimize`. When the dollars are the complaint instead, the one to reach for is its sibling, `cost-optimize`.